**Is there anything in the Claude marketplace for Novu notifications?**

Yes, the Claude marketplace lists a plugin called Novu, found at claude.com/marketplace/plugins/novu. It provides skills for building multi-channel notifications with Novu, meaning notifications that go out over more than one channel. The plugin's listing names the work those skills handle: designing workflows, writing step content for the Novu Dashboard, triggering notifications, managing subscribers and their preferences, adding the in-app Inbox, defining workflows in code with `@novu/framework`, and connecting a Novu managed agent to a channel. Anyone looking for it in the marketplace should search under the plain name Novu.